**Getting the 1 MB skill limit with a gateway alias (Claude Desktop on 3P)**

A gateway alias or an Amazon Bedrock application inference profile ARN may route to Claude Opus 5.5 and still not unlock the 1 MB skill scanning limit in Claude Desktop on third-party (3P). The app recognizes IDs that providers use, like `us.anthropic.claude-sonnet-5-5` or `claude-opus-5-5`. Setting `anthropicFamilyTier` won't help, since it leaves the size limits alone. On that ID's `inferenceModels` entry, set `behavesAs` to the value matching the underlying model: `claude-opus-5-5` in this case, otherwise `claude-opus-5-6`, `claude-sonnet-5-6`, or `claude-sonnet-5-5`. Expect sessions that use the ID to behave differently as a result.